Claude is switched off in a workspace that an advertising-tech company uses to talk with outside partners. Still, a channel shared with one partner shows up among Claude's channels, carrying a guest setting that the developer never wrote.

This is a specific exception under Claude Tag read-only mode, in the Claude Tag API (beta, available to Claude Enterprise organizations only). Normally, adding Claude to a channel in Slack doesn't set the channel up where Claude is off. A Slack Connect channel, meaning one shared with another organization, can differ: adding Claude can set it up even where Claude is off, if Claude can't confirm that a full member of the developer's own organization added it.

A channel set up this way stores the guest policy `restrict`, which explains the `guest_policy` value the developer found on it.